Under Directory in Organization settings in Claude, connector owners can find performance data for the connectors they have published in the directory. That location holds the Claude connector observability dashboard. Anthropic released it on June 8, 2026, describing it on that date as "Available today in public beta." It calls for Admin or Owner access on a Team or Enterprise plan, with delegation by Owners possible on Enterprise.